**Why can't I list groups from my Claude Console organization?**

*A friend at a Claude Enterprise shop shared his scripts. The member listing runs for me with my own key, but nothing involving groups or custom roles does. Am I on the wrong API?*

You're on the same API he is. The Admin API is one set of endpoints under `https://api.anthropic.com/v1/organizations/`, and each organization type can call a different subset. Members and invites are shared: Claude Console (Claude Platform) and Claude Enterprise (claude.ai) organizations call the very same endpoints, authenticating with different Admin API keys.

Groups (`/v1/organizations/rbac_groups/...`) and custom roles (`/v1/organizations/rbac_roles`) exist only for Claude Enterprise, so those scripts have no use in a Console organization. The split runs the other way too: the workspace, API key, and rate limit endpoints are Console-only.